Tracing a workspace rate-limit entry back to the organization's RateLimit entry takes the attribute `rate_limit_id`, which holds that organization entry's `id`. The workspace concerned is identified by `workspace_id`. The rate-limit group is given in `group`, the workspace's limiter values for it are in `limits`, and model names are in `models`. These five read-only attributes make up one entry of `items` in the Anthropic Terraform provider's `anthropic_workspace_rate_limits` data source.